A recipe parser that requires a cooking time will meet recipes that give none. With structured outputs or strict tool use, Claude Sonnet 5.6 can then make up a time or fail to match the schema. Telling it in the prompt to return `null` isn't enough, so the schema itself must permit the gap, such as through a `{"type": "null"}` branch in `anyOf`. The same request needs spare token room, since output tokens consumed can exceed those returned. Estimate the output including thinking, roughly double it, and put that figure in `max_tokens` (Java, PHP: `maxTokens`; C#, Go: `MaxTokens`).